customize is a skill in the AI Governance Legal plugin from the Claude marketplace. It offers guided customization of the user's AI governance practice profile. With it, a user can change one thing without re-running the whole cold-start interview, which is the interview through which the plugin learns the user's practice. Adjustable items include risk posture, escalation contacts and use-case registry entries.